Cove is a visual workspace in which users think alongside an AI collaborator. It differs from traditional chatbots and AI assistants by offering a canvas-like environment where ideas can be explored visually and non-linearly. The Cove customer case study on claude.com describes this approach as mimicking natural thought processes. The product is built on multiple Claude models, which Cove implemented to create a thought partner that helps users tackle complex projects and ideas.